**When Google's OAuth verification applies to Claude Desktop on 3P**

Opening in-app Google sign-in to more than test users can require Google's OAuth verification process. Claude Desktop on 3P asks for `https://www.googleapis.com/auth/cloud-platform` when it signs users in to Google Cloud's Agent Platform (formerly Vertex AI), and Google treats this as a sensitive scope. The requirement falls on administrators whose Google Cloud project lies outside any Google Workspace organization, because such a project has no choice of consent screen user type: it must be configured as **External**.